A QA team has Claude click through a desktop accounting program to check each release. Their harness runs on Amazon Bedrock and declares `computer_20251124`. After they switch the model to Claude Sonnet 5.6, the requests are rejected.

The harness relies on computer use, a client-implemented tool offered on all five Claude platforms: the first-party Claude API, Claude Platform on AWS, Amazon Bedrock, Google Cloud Vertex AI and Microsoft Foundry. It comes in different versions. The toolset `computer_toolset_20260801` is generally available and needs no beta header, while `computer_20251124` and older versions are beta on all five platforms.

Claude Sonnet 5.6 and Claude Opus 5.6 reject the earlier tools, and Amazon Bedrock is no exception for these two models. The team replaces `computer_20251124` with `computer_toolset_20260801` in the harness, which also moves them off a beta version and onto the generally available one.